Claude Sonnet 5 is more agentic in its default behavior than Claude Sonnet 4.6. In practice this shows up in two ways: the newer model is quicker to call the tools it has been given, and it more readily runs self-verification loops, in which it checks its own work. A developer moving an agent from Claude Sonnet 4.6 to Claude Sonnet 5 should expect both habits to appear without any special prompting.